The initiating-coverage skill in Anthropic's financial-services repository, a five-task workflow for equity research initiation reports, points to supplementary files for two of its tasks. Task 3 (valuation) has `references/valuation-methodologies.md`, a deep dive on DCF (discounted cash flow) and comps (comparable companies). Task 5 (report assembly) has two: `assets/report-template.md` for report structure and `assets/quality-checklist.md` for quality checks.